**Skill security scan activity types**

`claude_skill_security_scan_completed` appears in the Compliance API activity feed (`GET /v1/compliance/activities`) when a security scan of a skill completes and produces a verdict. Its companion, `claude_skill_security_scan_override_updated`, appears when an administrator allows a skill version despite its scan's verdict, and also when that allowance is revoked. For a skill that works as a plugin, the feed uses `claude_plugin_security_scan_completed` and `claude_plugin_security_scan_override_updated` in their place.